**Status of Binder Gauntlet's Route B**

The cluster README of Binder Gauntlet, the binder design plugin in anthropics/life-sciences, opens with a status line for Route B, which runs GPU steps as cluster batch jobs: "written down, not yet run on a customer's cluster." According to the README, the underlying design loop has been run many times on single data-centre GPUs, the setup known as Route A. The untested part is pushing each step through a cluster scheduler from a Claude Code session. Users are told to expect adjustments to node selection, storage and the image for their own site.